# How to set up Claude Code in a repository for the first time

1. **Sign in and pick your settings.** Start `claude` in the project directory. Use `/login` to authenticate or switch accounts, and `/logout` to sign out. Run `/model` to see or change the active model. Run `/config` (alias `/settings`) to set the theme, defaults and editor mode.

2. **Find out which commands you have.** Any input that begins with `/` is a command. Typing `/` on an empty prompt shows every command in your setup, including custom, plugin and MCP-provided ones (MCP is the Model Context Protocol, which connects external systems to Claude as tools). `/help` also lists the available commands. A few commands vary by platform and plan. Custom commands are skills that your team defines in `.claude/skills/<name>/SKILL.md`, and the legacy `.claude/commands/` path still works.

3. **Create project memory.** Run `/init`. Claude explores the codebase and generates a starter `CLAUDE.md`, a markdown file for the project's conventions, commands and constraints. Claude reads it automatically at the start of every session, whether it lives in the project root, your home directory or a subfolder. Use `/memory` to view or edit the files in scope.

4. **Add any other directory the task needs.** If the work touches a shared library stored elsewhere, `/add-dir` grants Claude file access to that additional directory for the current session.

5. **Plan the first task before executing it.** Enter plan mode with a task description:

```
/plan add pagination to the orders list
```

In this read-only mode Claude explores, explains and proposes, without editing files or running commands, so you can review the approach first. Shift+Tab also toggles plan mode.